For the hardest step of a porting job, Felix wants `xhigh` effort with ultracode switched on. He passed `effortLevel: "ultracode"` to the TypeScript Agent SDK's `applyFlagSettings()`, the `Query` method that changes a running session's settings, and found the value missing from the declared type.

The method accepts `"ultracode"` on Claude Code v2.1.203 or later, where it requests `xhigh` effort with ultracode on, but its TypeScript declaration omits that value. Two keys give the same result:

```typescript
await q.applyFlagSettings({ ultracode: true, effortLevel: "xhigh" });
```

Passing `{ ultracode: true }` alone turns ultracode on at the session's current effort level. Before v2.1.284, that key alone also set the level to `xhigh`.

The `"ultracode"` value works only in `applyFlagSettings()`, not in the `effortLevel` key of a settings file. The method is TypeScript-only and needs streaming input mode.